Agents at a real estate brokerage dial clients on Zoom Phone and then type the call details into their customer database. The brokerage's in-house developer is asked to let agents place calls from a client's record and have those calls logged there.

This matches Zoom Phone Smart Embed CRM Integration, a use case in the `zoom-general` skill of the partner-built Zoom plugin for Claude. It builds CRM (customer relationship management) dialer and call logging flows using Smart Embed plus Phone APIs. The skill's index describes it as integrating Smart Embed events, Phone APIs and CRM workflows with migration-safe data handling.

Three plugin skills are needed: `phone`, `zoom-oauth` and `zoom-webhooks`. Webhooks are event notifications sent by HTTP POST to an endpoint the developer runs. She starts from `use-cases/zoom-phone-smart-embed-crm.md`. The plugin is in Anthropic's knowledge-work-plugins GitHub repository.